**Q: I inherited a Claude Opus 4.5 service and need to tune it. Which do I decide first, the thinking budget or effort?**

Start with effort. On Claude Opus 4.5 the two settings are used together, in this order: set the effort level that fits your task, then set `budget_tokens`, the thinking token budget, according to how much reasoning depth the task needs. Effort, set with `output_config.effort` in the Messages API, controls how much work goes into the whole response, while the budget concerns the thinking. Claude Opus 4.5 is the only extended-thinking-only model that supports effort. Since you now own the service, note that the model is deprecated on Anthropic-operated platforms, and partner-operated platforms set their own retirement schedules.